A conference app uploads session schedules so that Claude can answer attendee questions. The schedules are useless after the event, and the developer has been tracking end dates in a spreadsheet.

Claude Platform's Files API accepts an upload parameter, `expires_in_seconds`, that sets when a file expires. The value is a whole number of seconds from 3,600 (1 hour) to 7,776,000 (90 days). The count starts at the upload, not at the start of the event, so a schedule uploaded a week early needs that week included in the number.

The expiry can't be changed later. If the organizers extend the conference, the existing file keeps its original expiry, and the app would upload the schedule again with a new value. Lifetimes of ten minutes or six months fall outside the allowed range. A schedule uploaded with no expiry persists until it is deleted.